# Code review: tracing settings for a chat feature using the Anthropic C# SDK

A pull request added OpenTelemetry tracing to a chat feature that calls the Claude API. Its stated goals were to record content in traces and to label each conversation's calls with one ID. The submitted code, where `parameters` is the message request:

```csharp
using Anthropic;

AnthropicClient client = new();

var conversation = client.WithOptions(options => options with
{
    OpenTelemetryRequest = new() { ConversationId = "conv_42" },
});
var message = await client.Messages.Create(parameters);
```

**Comment 1: the call uses the wrong client.** `WithOptions` returns a derived client that carries the `ConversationId`. The last line calls `client`, so it bypasses `conversation`. Calls that belong to the conversation should go through `conversation.Messages.Create(parameters)`.

**Comment 2: content recording is never requested.** To record content, construct the client with `ContentMode` set to `OpenTelemetryContentMode.Content`, nested in `Traces` inside `OpenTelemetry`.

**Comment 3: an import is missing for that change.** `OpenTelemetryContentMode` lives in `Anthropic.Core`. For later work, `ActivitySource` and `Activity` come from `System.Diagnostics`, and `TraceContextPropagator` and `PropagationContext` come from `OpenTelemetry.Context.Propagation`. Tracing code also draws on `Anthropic`, `OpenTelemetry` and `OpenTelemetry.Trace`.

The revised version:

```csharp
using Anthropic;
using Anthropic.Core;

AnthropicClient client = new()
{
    OpenTelemetry = new() { Traces = new() { ContentMode = OpenTelemetryContentMode.Content } },
};

var conversation = client.WithOptions(options => options with
{
    OpenTelemetryRequest = new() { ConversationId = "conv_42" },
});
var message = await conversation.Messages.Create(parameters);
```